**Q: Anyone on the internet can use our product, so its OAuth app for signing in with Claude should be a "public client," right?**

No, the word doesn't describe your audience. The client type depends on whether the app has a back end, meaning a server that you run. With a back end, choose a confidential client: that server authenticates the app with a client secret or a signed JWT. A public client is for a desktop, mobile, or CLI app that has no back end. It sends no credential and skips client authentication setup entirely. One case needs care: an app that runs only in a browser should add a back end and be a confidential client. Signing in with Claude is in beta, and its behavior can change.